**What's the size cutoff for files getting embedded in a hillclimb report?**

It is 2 MB. Under the hillclimb state schema (v2), an `Attachment` points at its content through `ref`. When `ref` is a path and the file is under 2 MB, the build inlines it as a `data:` URI. A larger file is not inlined, and the report shows a download chip for it instead.

```json
[
  { "kind": "image", "ref": "inputs/thumb.png" },
  { "kind": "image", "ref": "inputs/full-scan.png" }
]
```

Suppose `thumb.png` is 300 KB and `full-scan.png` is 9 MB. The first is embedded when the report is built, while the second appears as a chip. The threshold is stated for `ref` values that are paths, which are relative to the flow root.